**In Go I gave `MemorySyncInterval` a negative duration on a shared worker, figuring sessions with memory stores would be rejected and the rest would run lighter. Safe? This is self-hosted Claude Managed Agents.**

No, those sessions aren't rejected. A negative duration on the Go `EnvironmentWorker` (equivalent to `None` for Python's `memory_sync_interval` or `null` for TypeScript's `memorySyncIntervalMs`) disables memory support completely. If such a worker picks up a session that has stores attached, the session goes ahead without them: nothing is downloaded and nothing is synced. Meanwhile the session's system prompt continues to describe the stores to the agent, so the agent is told about memory that was never put in the sandbox.

Disable memory only on a worker whose sessions never attach a memory store. A shared worker that may receive either kind of session should keep a valid interval (default 15 s, minimum 5 s).